**Setting up tables and records with Claude in Softr**

A project that needs tables and matching fields, records structured and imported, or a look through data sources the user has connected earlier can have Claude do that work inside Softr, an AI app builder. These tasks make up the "Databases" capability that the Claude marketplace listing describes for the Softr connector.